**Questions and answers about a standup drafted by the Slack plugin**

These answers concern the `standup` command in the partner-built Slack plugin, published in the GitHub repository anthropics/knowledge-work-plugins. The command instructs Claude to write a standup update from the user's recent Slack messages.

*What counts as a blocker?*
The command recognizes three kinds: a question the user asked that went unanswered, an issue that was raised, and an explicit mention of being stuck. An unanswered question therefore qualifies even when the user never said they were stuck.

*How are replies inside threads handled?*
For any message that is in a thread, Claude is directed to use `slack_read_thread`. The tool supplies the full context, which the command asks for so that the user's contribution is described accurately.

*What does the draft look like?*
It opens with the heading `*Standup for <display name> — <today's date>*`. Three bulleted sections come after it, in this order: `*Done:*`, `*Doing:*` and `*Blockers:*`. The template allows the Blockers section to read "None".

*What happens once the draft is written?*
The command's final step has Claude show the standup to the user for review. The user may then edit it or adjust it. Posting is offered as something the user can request, by asking Claude to post the update to a specific channel in Slack.